Kenji maintains typed data models for a university research lab's software. He is adding a step that fetches one person from the lab's Anthropic organization, and he has been storing the reply in a loosely named variable called `result` because he doesn't know what kind of thing comes back.

The call he makes is Get User in the Claude API, `GET /v1/organizations/users/{user_id}`, which looks up an organization member by user ID. Its return value is an `OrganizationUser` object: one object representing the requested member. An example of a successful response looks like this:

```json
{
  "id": "user_01WxYzAbCdEfGhJkMnPqRsTu",
  "added_at": "2024-10-30T23:58:27.427722Z",
  "email": "user@example.com",
  "name": "Jane Doe",
  "role": "admin",
  "type": "user"
}
```

Kenji names his own model `OrganizationUser` to match the API's term and parses the reply as a single JSON object.